`ZOOM_MEETING_NUMBER` holds the meeting identifier in the Android Meeting SDK environment variables reference of the Zoom plugin, a partner-built Claude plugin in Anthropic's knowledge-work-plugins repository. Its requirement is listed as "Join/start", meaning the value is needed when joining a meeting or starting one. The reference names three places to get it: the Zoom invite, the web portal, or the Meetings API.